Two metadata fields followed by a prompt make up the whole structure of one command file in the chief of staff agent example of Anthropic's claude-cookbooks repository. The metadata comes first, as front matter fenced by `---` lines: one field gives the command's name and the other describes it in a single line. The prompt body begins below it.

```
---
name: talent-scan
description: Scan the talent market for specific roles and provide hiring recommendations
---

Use the recruiter subagent to perform a talent market scan for: $ARGUMENTS
```

This Markdown file is `talent-scan.md`, and the command it defines is `talent-scan`.